# When the file and the live resource differ: what `ant apply` does

`ant apply` (`ant` CLI 1.30.0 or later) keeps Claude API resources in line with files. Run without arguments, it reconciles each file tracked in its lockfile, `claude-lock.json`, and at a terminal it offers to add untracked resource files found under the lockfile's directory. The outcome for a given difference depends on its cause.

**You changed a value in the file.** The plan shows an update.

**You deleted a field from the file.** The resource's field is cleared if the API permits clearing it. If not, the current value stays.

**The resource has a field that your file never set.** It keeps its current value.

**Someone edited, archived or deleted the resource elsewhere**, such as in the Claude Console. The plan closes with `This plan cannot be applied:` and a reason, and the command exits with `refusing to apply`. Passing `--force` overwrites the edit or creates a replacement resource.

**A deployment was paused or unpaused.** This counts as an outside edit, including an automatic pause after a failed run. From CLI version 2.18.0 on, a deployment paused or unpaused since its last apply is refused, even if the server did the pausing. Each time, confirm that nobody made other changes, because `--force` would overwrite those as well, and then pass it for that apply only:

```bash
ant apply --force
```

The flag clears the refusal but does not unpause the deployment.

**Nothing changed, yet a deployment is refused.** Check the CLI version. Some older versions read the deployment response's `async_tools` field as an edit, and updating to 2.18.0 or later avoids that.